Because the Claude Console preselects the newest version of Anthropic's eligibility list, a customer matched against an earlier version needs a manual choice when being marked for Enterprise Frontier Safeguards (EFS). The marking itself is done by an Organization Admin, who turns on **EFS eligible** in an existing user profile or starts with **Add user profile** on the User profiles page. The control for picking the earlier version is labeled **Eligibility list version**.